The earlier version of Claude Security was retired on November 23, 2026. It doesn't run scans anymore, and users can neither open it nor export findings from it. Most projects were moved automatically to the new experience: the findings were copied to a new project, and the original project was archived. Some projects weren't moved, including those a user had archived. Claude Security, Claude's vulnerability scanning capability, is in beta on Enterprise plans.